A self-hosted sandbox changes where a Claude Managed Agents agent executes its tools: on your infrastructure instead of in an Anthropic-managed cloud sandbox. It leaves HIPAA status as it was. Managed Agents is not eligible for HIPAA, and that ineligibility applies to all of its sub-features. Self-hosted sandboxes, which are in beta on every model, are one of those sub-features and share the "Not eligible" status.